**Q: We're the plaintiff. What do the red, yellow and white circles mean in a chronology from Anthropic's litigation-legal plugin?**

They are significance tags, and the chronology skill in the claude-for-legal repository defines them by side. Under its plaintiff, or offensive, framing, 🔴 marks three kinds of event: those that establish elements of the claim (liability, causation, damages, notice), those that close gaps the defense will try to open, and those that start statute-of-limitations clocks in the plaintiff's favor. 🟡 goes to events that support the claim but are subject to impeachment. ⚪ is background context.